The model compatibility table of the advisor tool defines which agent and advisor models can pair in Claude Managed Agents (beta; no advisor models on Amazon Bedrock). An advisor, the model the primary thread consults, must reach a minimum capability level and be at least as capable as the agent's own model. The platform verifies this when the agent is saved, when a session is created, and when each consultation begins. The first two checks reject a bad pairing with a 400 validation error. The third fails that one consultation and lets the session continue.